You have created a key in Azure Key Vault, AWS KMS or Google Cloud KMS and want Anthropic to encrypt Claude Platform data with it. Register it with Anthropic next, following the guide for that service. Then attach this customer-managed key (CMEK), which is a permanent step done once per workspace. In the Claude Console, go to Data retention (https://platform.claude.com/data-controls/retention), choose the workspace at the top, and save your selection in the setting labeled **Encryption key**.